Perseus Vault is not limited to a single client, according to its Claude marketplace listing, which says the memory plugin works with any MCP host, meaning an application that connects to tools over the Model Context Protocol. The listing names five hosts as examples: Claude Desktop, Claude Code, Cursor, Hermes Agent and Perseus. It adds "and more" after that list.